**Helm with a secrets tool: no old Secret to delete**

**Helm with a secrets tool** is the connect token switch path for Claude Enterprise MCP tunnel installs where a tool writes the token into the Secret. Such an install keeps that Secret. The tool writes the new token into it, and the pods restart when you give `tunnel.tokenVersion` any new value and apply the change. Because no new Secret appears, the cleanup after revocation doesn't cover it. That cleanup applies to clusters where a new Secret was created.